**I never set effort in my Claude API requests. If I swap Claude Opus 4.5 for Claude Opus 5.6, do I get the same level?**

The level changes, because the two models have different defaults for the effort parameter on the Claude API. Claude Opus 4.5 supports effort and defaults to `high`, whereas Claude Opus 5.6 defaults to `medium`. A request that leaves effort unset thus goes from `high` to `medium` after the swap. Among the other current models, Claude Fable 5.2 defaults to `high`, and Claude Sonnet 5.6 and Claude Haiku 5.5 default to `medium`. On models with adaptive thinking, including Claude Opus 5.6, effort steers how much the model decides to think.